**Q: So trade-study-report will run the simulations on each design option and then rank them, right?**

No. The trade-study-report skill in Anthropic's Claude for Manufacturing plugin does not run engineering analysis. It reads scores that already exist and turns them into a ranked, defensible comparison. Those scores can come from three kinds of places: the variant manifest output by the plugin's `design-space-explore` skill, a simulation report, or engineering judgment. Judgment is accepted as long as it is stated plainly as judgment. If you need simulation results for an option, they have to be produced elsewhere first and then handed to the skill.